**How to set up a Rust project for the Claude API**

Anthropic's Rust SDK for the Claude API is published as the `anthropic` crate. It is in beta, which means a minor release, such as the step from 0.1 to 0.2, can change its interface.

1. Check the toolchain. You need Rust 1.94.1 or later, and a C compiler must be available.

2. Add the dependencies. The SDK offers only an async interface, so the setup includes Tokio:

```bash
cargo add anthropic
cargo add tokio --features macros,rt-multi-thread
```

3. If the program will call the Admin API, enable that feature too:

```bash
cargo add anthropic --features admin
```

4. Look at the version Cargo chose. Official releases begin at 0.1.0. The 0.0.x versions under the same crate name are a community project whose interface is different. Cargo selects 0.0.x when the toolchain or the project's `rust-version` is too old. In that case, run `cargo remove anthropic`, update whichever is out of date, and add the crate again.

5. Create the client. `Client::from_env()` plays the role of a zero-argument client, and `Client::new(key)` accepts a key that you pass in explicitly. Construct the client a single time and clone it wherever it is needed.

6. Use the reference material that ships with the crate. After installation, its source is under `~/.cargo/registry/src/`. There, `api.md` lists every method, and the `examples/` directory holds complete programs. For topics such as timeouts, see `https://platform.claude.com/docs/en/cli-sdks-libraries/sdks/rust.md`.